Two configurations of a Claude API application can be ranked wrongly if the only thing compared is what each pays per token. The comparison has to include whether the work actually gets done, so cost and quality are examined side by side in every judgment. The unit that captures both is cost per completed task, and it is the figure that Claude API cost optimization aims to lower.